Customers of a small reseller often ask Ingrid to add an extra Zoom plan to their child account, change their main plan, or cancel something. She wants to automate these requests and expects to choose among several billing permissions.

There is only one to consider. In the classic OAuth scopes reference of the Zoom plugin, in Anthropic's knowledge-work-plugins repository, the Billing category holds a single scope, `billing:master`, described as "View and manage sub account's billing info". Its plan APIs include "Subscribe an account to a plan", "Subscribe subaccount to an additional plan", "Update a base plan", "Update an account's additional plan", "Cancel a base plan" and "Cancel additional plans". To check what a customer has before changing it, Ingrid will find "Get account plan information" and "Get plan usage" under the same scope.